**Q: Our platform team cares about automation, and our admins care about control over where Claude speaks in Slack. Do we need two different tools?**

No, the Claude Tag API serves both groups. It manages Claude Tag (Claude as a Slack teammate), is in beta, and is open to Claude Enterprise organizations only.

For the admins:
- Turn Claude on only in channels that have been approved.
- Audit the Claude Tag settings.

For the platform team:
- Keep the configuration in version control.
- Manage Claude Tag with Terraform.
- Have a script give a channel its tools.

Any one of these needs is a reason to adopt it. Certain tasks still happen in claude.ai, and connecting a Slack workspace is one of them.